A dental lab runs two assistants. One answers order questions and only rarely starts a slow job. The other designs crowns, and nearly every design keeps the chat silent for fifteen minutes. The developer wants smaller requests for both.

Message threads on the Claude Messages API (beta, header `message-threads-2026-08-12`) provide that: later requests send only new messages. With async tools, though, the deciding number is how often a call would outlive the thread, which expires 5 minutes after its last request. A late result, the output of a call delivered in a later turn, then gets a 404 error, and the full conversation has to be replayed.

For the crown designer, most late results would end that way, so its conversations should be sent without `thread`. The order assistant can use a thread, provided it handles `thread_not_found` each time it sends a late result.